**Q: `"disableDeepLinkRegistration": true` is what I should write, right? It looks like a Boolean.**

It isn't a Boolean, despite the name. The Claude Code setting `disableDeepLinkRegistration` takes the string `"disable"`:

```json
{
  "disableDeepLinkRegistration": "disable"
}
```

You can put it in any settings file: user (`~/.claude/settings.json`), project (`.claude/settings.json`), local (`.claude/settings.local.json`), or managed. With that value, Claude Code doesn't register the `claude-cli://` protocol handler with the operating system. That handler serves deep links, which let external tools open a session with a pre-filled prompt. The key is unset by default, and in that state Claude Code registers the handler.